A leftover request setting can raise costs or break calls when a project goes from Claude Opus 4.6 to Claude Opus 5.6. With the older model it may have had no effect on speed, since requests could be accepted and served at standard speed. The newer model treats it as a fast mode request: premium billing if fast mode is available, an error if not. To remain at standard speed, search the code for `speed: "fast"` and delete it.